**I know how to handle the API server errors message from Claude in Slack, but today I got "Claude is over capacity right now." Is that a different procedure?**

The procedure is the same. In Claude Tag, messages that start "Claude is over capacity right now" and "I hit API rate limits" behave just like the one that starts "I hit repeated API server errors". Claude retries automatically, and mentioning it in the same Slack thread makes it retry sooner.

So when the message says a retry is coming, you can wait for it. The wait Claude names grows with each retry. If the message instead says Claude stopped after retrying and asks for a mention, mention Claude in that thread to continue.